**Tracing a logged Claude Tag response back to its Bundle**

Given a logged API response whose `id` has the prefix `apr_` and whose `type` reads `bundle_domain`, the object is a Claude Tag allow or block entry, and its `bundle_id` field says which Bundle holds it. When searching the reference or reading an error message from the Claude Tag API (beta, Claude Enterprise organizations only), expect that same domain entry to appear under the name Bundle Domain.